`UnsupportedProtocolVersionError` is the error that a Model Context Protocol (MCP) client handles when a server does not support the protocol version the client requested. In specification version 2026-07-28, it makes discovery skippable: a client may leave out `server/discover`, the method that reports a server's supported versions, invoke any RPC (remote procedure call) inline, and deal with this error if it arrives. On stdio, a client that also supports legacy `initialize` servers SHOULD still send `server/discover` first.